Rebuilding environments from code is the rule at a car-rental booking company, so forwarding Claude activity to its monitoring tool must be scripted too. The Claude API sends OpenTelemetry spans to a destination, which names your observability platform's OTLP endpoint and how to authenticate with it. The Admin API creates one; in the Anthropic Python SDK:

```python
client = anthropic.Anthropic()

destination = client.organization.telemetry_destinations.create(
    endpoint_url="https://gateway.example.com/otlp",
    headers={"authorization": "Bearer YOUR_OBSERVABILITY_API_KEY"},
    traces={"content_mode": "metadata_only"},
    workspaces={"type": "all"},
)

print(destination.id)
```

`endpoint_url` and `headers` describe your platform, `traces` sets the content mode, and `workspaces` sets coverage. The returned object carries an `id`. Admin credentials are required: on the Claude API, an admin CLI sign-in or an `org:admin` token for a service account with the admin role, never a Console Admin API key. Once traces are delivered, the service you chose holds them outside Anthropic, under its own retention and access controls.